Re-read, then retry: that is how a Claude Managed Agents caller recovers when an agent update comes back with status 409. Say the agent has moved to version 8 while the caller still expects 7. The request is rejected even if it asks for values the agent already stores. Fetching `GET /v1/agents/{id}` gives the current number for the next attempt. The check is triggered by sending `version` (minimum 1) on `POST /v1/agents/{id}`, the recommended default and the fit for interactive callers.

Retry body:

```json
{"version": 8, "description": "Release notes writer"}
```